**Q: Could someone show me the full JSON a hook should return to swap out what Claude sees from a shell command in Claude Code?**

Return this from a `PostToolUse` hook, the kind that runs after a tool completes, for a `Bash` call:

```json
{
  "hookSpecificOutput": {
    "hookEventName": "PostToolUse",
    "additionalContext": "Additional information for Claude",
    "updatedToolOutput": {
      "stdout": "[redacted]",
      "stderr": "",
      "interrupted": false,
      "isImage": false
    }
  }
}
```

`updatedToolOutput` is the replacement result. It mirrors the `Bash` tool's output shape of `stdout`, `stderr`, `interrupted` and `isImage`, and a mismatched shape can leave Claude with the original output. `additionalContext` is a string added to Claude's context alongside the result. The command itself has already executed at this point, so the hook changes what Claude is sent and not what the command did.